**Q: Two worries about our Claude support agent: users trying to trick it into saying nasty stuff, and it losing its persona halfway through a long chat. Are there guardrails for those?**

Yes, each worry has its own. The first is called a jailbreak: a user exploits model vulnerabilities to get inappropriate content generated. To mitigate jailbreaks in a Claude customer support chatbot, apply methods such as harmlessness screens and input validation.

Your second worry falls under output consistency. Increasing output consistency is meant to keep Claude from shifting style or slipping out of character, and that goal holds even when an interaction runs long and gets complex. Both measures build on the resilience that Claude already has to misuse and inappropriate responses.